**Wiring a blocking script to skill-loading commands in Claude Code**

To have a blocking script at `.claude/hooks/block-rm.sh` inspect the shell commands that skills inject as they load, add a hook to `.claude/settings.json`. The version shown suits macOS and Linux and runs the script in exec form, while Windows needs its own `command` and `args`. It matches both shell tools, blocks on failure, and sits under the `PreSkillShellCommand` key, which requires Claude Code v2.1.332 or later.

```json
{"hooks": {"PreSkillShellCommand": [{"matcher": "Bash|PowerShell", "hooks": [{"type": "command", "command": "${CLAUDE_PROJECT_DIR}/.claude/hooks/block-rm.sh", "args": [], "onFailure": "block"}]}]}}
```